**Using `new ZoomRateLimitedQueue(10, 100)`**

`new ZoomRateLimitedQueue(10, 100)` creates the request queue in the usage example of the Zoom plugin's rate-limiting guide, found in Anthropic's knowledge-work-plugins repository. The guide describes this configuration as processing at most 10 requests per second. Each Zoom API call is wrapped in a function and handed to `queue.add`, which returns a promise. `Promise.all` then collects the results for the whole list of user IDs.

```javascript
// Usage — process 10 requests/sec max
const queue = new ZoomRateLimitedQueue(10, 100);

const userIds = ['user1', 'user2', 'user3', /* ... */];
const results = await Promise.all(
  userIds.map(id =>
    queue.add(() => zoom.request('GET', `/users/${id}`))
  )
);
```